The Lumin plugin for Claude, which handles contracts, templates, e-signatures and PDFs, lists 16 tools on the Claude marketplace. Two of them concern the account and the workspace:

- `get_lumin_user_information`
- `get_workspace_info`

Three others concern files and documents:

- `upload_file_to_lumin`
- `lumin_markdown2pdf`
- `search_lumin_documents`

The remaining tools relate to templates, signature requests and agreements.